While Claude Code updates her pricing calculator artifact, Hana, a product manager, sees a red line under the Artifact call and fears that her page was overwritten:

```text
Not published: Claude sent the same content again after a newer version of the artifact turned it away.
```

Nothing was overwritten. This line means that Claude Code stopped a repeated publish. The artifact did not change, and the file that Claude publishes from had nothing written to it. A second wording has the same meaning: `Not published: Claude sent its changes again over the same file after a newer version of the artifact turned them away.` Hana doesn't have to act as long as Claude keeps working and publishes. She steps in only if Claude stops without publishing, and the final sentence of the red line says what Claude has to do next.